**How Brex arrived at Claude in Amazon Bedrock: a timeline**

**Starting point.** Brex, based in North America and operating in financial services, offers one platform that combines global corporate cards, spend management, banking and travel.

**Beginning in 2023: exploring models.** According to Anthropic's customer case study, Brex started looking at various AI models that year.

**The model decision.** Brex picked Claude. The case study names Claude's technical capabilities as one reason and Anthropic's approach to model development and security as the other.

**The platform.** Brex deployed Claude through Amazon Bedrock, with Amazon Web Services (AWS) as its partner. Jin Shao, a software engineer at Brex, argued that a large language model (LLM) alone does not make an effective AI application: "you need knowledge bases, prompt management systems, and robust security controls." Shao said Amazon Bedrock supplies all of these in one place, which lowered Brex's integration overhead.

**At the time of the case study.** Brex's enterprise revenue had grown 80% in the past year, the study reported, and the company served over 200 public companies. That enterprise business made the alignment between the AWS environment and Brex's enterprise security requirements a key consideration. The study describes Brex as integrating AI capabilities directly into its core product offerings.